# Briefing: credentials, bots and sample code in the Zoom Meeting SDK skill

**Subject.** `build-zoom-meeting-sdk-app` is the reference skill for the Zoom Meeting SDK in the partner-built Zoom plugin, published in anthropics/knowledge-work-plugins.

**Credentials.** Two values come from the Zoom Marketplace: the SDK Key and the SDK Secret. The signature is a JWT (JSON Web Token) signed with the SDK Secret.

**Authentication references.** Among its feature references, the skill lists one on SDK JWT generation (`references/authorization.md`), a signature root-cause playbook (`references/signature-playbook.md`), and one on bot authentication (`references/bot-authentication.md`) that compares three token types: ZAK vs OBF vs JWT.

**Other feature references.** Further documents cover programmatic breakout room management, AI Companion controls in meetings, webinar SDK features, and joining multiple meetings or running multiple instances. A triage intake document lists what to ask first, and a troubleshooting document collects common issues and solutions.

**Raw media.** According to the skill, the Linux SDK is for C++ headless bots and the Windows SDK is for C++ desktop applications. It lists raw media access for both.

**Official samples.** The skill points to Zoom's own repositories under github.com/zoom:

| Type | Repository |
|---|---|
| Auth | `meetingsdk-auth-endpoint-sample` |
| Linux Headless | `meetingsdk-headless-linux-sample` |
| Linux Raw Data | `meetingsdk-linux-raw-recording-sample` |
| Web | `meetingsdk-web-sample` |
| Web NPM | `meetingsdk-web` |
| React | `meetingsdk-react-sample` |
| Angular | `meetingsdk-angular-sample` |
| Vue.js | `meetingsdk-vuejs-sample` |

For a team planning a headless bot, the relevant entries are the bot authentication reference, the Linux guides and the two Linux samples.